A maintainer of a DNS-auditing utility scripts her whole workstation setup and compiles command-line programs herself wherever she can. She is adding Anthropic's `ant` CLI so she can sign in and try Claude Managed Agents (beta). Installing from source is supported through `go install`, with one prerequisite: Go 1.26.11 or later. If her toolchain is older, she upgrades it first. Her setup script then gains two lines:

```bash
go install github.com/anthropics/anthropic-cli/v2/cmd/ant@latest
export PATH="$PATH:$(go env GOPATH)/bin"
```

The first line builds the CLI and places the binary in `$(go env GOPATH)/bin`. The second adds that directory to `PATH` so the shell can locate `ant`; it is needed only when the directory is not on `PATH` already. Note the `/v2/` in the module path, which is part of the exact command.